Design work that doesn't appear right after a personal Claude account joins a Team or Enterprise workspace isn't necessarily lost. Where the organization has not yet enabled Claude Design, the design systems and projects have transferred and will show up once it is switched on. They are left out in two cases: when the organization has Claude Design turned off, and when the migration took place before August 14, 2026, the date from which Claude Design content is included.